**Do I need both tool-change headers?**

A developer who withdraws one tool by name and defines another in full, within the same Claude Messages API conversation, might expect to send two beta headers. A single one covers both operations: `inline-tools-2026-09-15` supports `tool_removal` and `tool_addition` by reference as well as by-value definitions, so `mid-conversation-tool-changes-2026-07-01` can be left off. Where a platform accepts both, the inline header is the one to send. Amazon Bedrock and Claude Models on Google Cloud (Google managed) are listed only for `mid-conversation-tool-changes-2026-07-01`.